The JWKS modes `explicit_url` and `inline` change how Claude Platform's Workload Identity Federation treats an issuer's `issuer_url`. JWKS means JSON Web Key Set. In those two modes, and in `discovery` mode once `jwks.discovery_base` is set, Anthropic makes no connection to `issuer_url`. The value serves only as a string that is compared with the `iss` claim of the incoming JWT. The usual public-host and port constraints therefore do not bind it there, and it may name an internal hostname or a non-standard port.